**PHP LSP for Claude Code: Questions and Answers**

*What has to be on the machine for the plugin to work?*
PHP LSP, a Claude marketplace plugin for Claude Code, relies on Intelephense. Intelephense is a PHP language server, a program that analyzes PHP code on behalf of a development tool. The plugin requires it to be installed globally, and the command for that is `npm install -g intelephense`.

*Which development features does it bring to `.php` files?*
The listing names six: real-time diagnostics, symbol search, find all references, go to definition, signature help and code completion. Diagnostics are reports of problems in the code, and signature help displays the parameters of a function or method.

*What is included out of the box?*
Advanced type support, syntax highlighting, code formatting and hover information all come with the plugin out of the box. Hover information is the detail a language server provides about a particular name in the code.

*Does a developer have to change how they work?*
The listing says to simply work with PHP files as normal. With the plugin installed and Intelephense available globally, Claude picks up the enhanced PHP intelligence automatically.

*What does Claude use the language server for?*
By the listing's account, Claude uses it to understand code better, to make accurate suggestions and to give reliable help with refactoring, which is the restructuring of existing code.